D7 of an 8D report, Prevent recurrence, needs a change that stops a problem from coming back, and a symptom cannot supply one; it only points to the person to speak with. An investigation therefore has to continue until it lands on a cause that a system-level change could prevent. Pressing past the symptom to that point is what the root-cause-capa skill, in the Claude for Manufacturing plugin, asks Claude to do.